**I see `<summary>` tags in my compacted conversation. The SDK parses those to pull out the summary, right?**

It doesn't. With SDK-based context compaction through the `compaction_control` parameter in the Anthropic Python SDK, the model does write its summary inside `<summary></summary>` tags, but the Claude Cookbook's November 24, 2025 recipe states that the tags aren't parsed. Their only job is to help guide the model as it writes. They show up because, once token usage passes the configured threshold, the SDK injects a summary prompt as a user turn and the model answers with a tagged summary. The history is then cleared and the task resumes from that summary.